A product manager at a logistics software company has been asked whether her team can start testing ways to give hosted agents larger jobs, and what the engineers must send in their requests to get access. On May 6, 2026, Anthropic announced that two ways to take on bigger jobs with Claude Managed Agents had reached public beta for API accounts. The first is multiagent orchestration, in which a lead agent delegates pieces of a job to specialist agents. The second is outcomes, in which a separate grader holds the work to a rubric that the developer writes. Both come under the standard Managed Agents beta header:

```
managed-agents-2026-04-01
```

She can tell her engineers that this one header covers both features. Her plan should record their status as public beta, as of the May 6, 2026 announcement.